**I'm reusing my plugin-reading client for connectors. What has to change in the requests?**

Attach a beta header to every call. The Connectors API, in beta for Claude Enterprise organizations and unavailable with HIPAA readiness enabled, requires `anthropic-beta: ce-connectors-2026-09-16`, and its endpoints answer 404 Not Found when the header is missing. The request line and that header look like this:

```http
GET /v1/organizations/connectors?organization_id=91012d09-e48b-438e-a489-1bebfd8fa6f9
anthropic-beta: ce-connectors-2026-09-16
```

Your organization-selection logic carries over unchanged. As with Plugins API reads, `organization_id` takes a linked organization's UUID or `org_`-prefixed ID. A Compliance Access Key covering the parent defaults to the organization it was created in, a restricted key reads only its own, and a key with no organization must always pass the parameter.